**From spec change to release in anthropic-sdk-rust: a sequence**

The Anthropic SDK for Rust is largely generated from the OpenAPI spec. The stages below arrange the rules from the CLAUDE.md of anthropics/anthropic-sdk-rust around one regeneration.

**A defect is found.** It is a spec bug if the generated types can't represent a real response, as with a missing field, an unknown enum member or a nullability mismatch. It is a generator bug if request building, retries, SSE decoding or serialization is broken. Either way the fix belongs upstream, and a local patch that has to land first says so in its PR.

**Hand edits accumulate.** Lines of one's own, such as a new file, a new method or a block in a method body, are usually fine at any size. Contributors keep `.stats.yml`, `scripts/mock-spec.json.gz` and other generator-only files out of their commits, avoid editing the generated workflows under `.github/workflows`, and add no comments marking code as generated or hand-written. The generator also owns `REVIEW.md` and everything in CLAUDE.md outside "This repository's own rules".

**A codegen push arrives.** The new output is merged with the hand edits, which survive but can conflict. Edits to lines the generator writes, like a method's parameters or its request building, are the likely conflicts. Whoever resolves one does not restore code that the generator removed.

**A version ships.** The `anthropic` crate follows SemVer by Cargo's definition, and new fields, variants and methods are not breaking. A minor release may alter beta items, defaults, retry rules and the minimum Rust version, and the changelog reports it.